**System messages that carry tool changes**

A system message holding a `tool_addition` block gives Claude a new tool in a conversation that's already running, and one holding a `tool_removal` block takes a tool away. The application appends the message to the conversation and sends the request with the beta header for its case. Meanwhile the `tools` parameter keeps its original value, which matters on Claude models with preserved thinking, such as `claude-fable-5-2`: editing a non-deferred tool in `tools` would invalidate existing thinking. An MCP server or plugin that connects partway through is handled in the same way.